**What an SSH host must reach, and what can be blocked, for Claude Desktop**

Blocking the Anthropic hosts that receive telemetry has no effect on a Claude Desktop SSH remote session. The Claude Code engine running on the remote host reports to them, as a local Code session does, unless telemetry is disabled. Other destinations are required: the host has to reach the organization's inference endpoint, along with its OTLP collector when one is configured. These make up the host's network access requirement.